**Five wrong assumptions about Claude Tag and the Activity Feed**

**"Any organization can call the Claude Tag API."** Access is limited to Claude Enterprise organizations. The API is in beta, under the beta header `experimental-claude-tag-2026-10-21`.

**"Edits in claude.ai need a separate log."** They don't. A change records identical events whichever way it was made, and one Activity Feed query returns changes from the API and from claude.ai. A few changes break this symmetry, and replacing a secret is one of them.

**"Turning on the Compliance API shows what happened last month."** Recording takes place only while the Compliance API is on for the organization. Anything changed before it was first turned on, or during a period when it was off, has no events.

**"Every API call leaves a trace."** Three kinds of request leave none: `GET` requests, requests refused before anything is stored, and requests that change nothing. The last group has one exception, which is a request that sends a secret.

**"The `cagt_` ID in an event can be looked up in an API response."** Events identify a Slack channel or workspace with an agent ID prefixed `cagt_`, and no Claude Tag API response includes it. The bridge to Slack is the `ccr_agent_slack_binding_created` event, which places `agent_id` beside `slack_team_id` and `slack_channel_id`. A workspace has an empty `slack_channel_id`. This works only if the feed recorded that binding event.

One assumption does hold: events show which key made an API change. Such an event's actor is an `api_actor` with the `apikey_` ID of the Enterprise Admin API key.